**Async LlamaIndex queries inside Jupyter**

Jupyter keeps its own event loop running in the background. Launching an event loop for asynchronous LlamaIndex queries therefore places one loop inside another, something that is ordinarily disallowed. The workaround in the Claude Cookbook's Python recipe SubQuestionQueryEngine (published March 1, 2024, with Claude Opus 5.5 as the LLM) is two lines: `import nest_asyncio` followed by `nest_asyncio.apply()`. Code that runs outside a Jupyter notebook does not need this step.